Halfway through a large refactor, backend engineer Dana has Claude Code hand part of the job to a helper agent, which Claude Code calls a subagent. Later the session shows a message about that subagent containing these words:

```
saved conversation has changed
```

She still needs the remaining files updated. Claude Code offers two ways forward when this message concerns a subagent. Dana can ask Claude to finish the task itself. Alternatively, she can ask Claude to start a new subagent, with one condition: the new subagent must not be a fork. Only a few files remain, so she writes, "Finish the refactor yourself." For a bigger remainder she would write, "Start a new subagent that isn't a fork and have it complete the work."